Ingrid's team deployed an MCP (Model Context Protocol) server at a URL, and she wants to connect to it from the MCP Inspector without adding it to any saved list. She also wonders whether she could use the same flags to redirect an entry in her server file.

Two flags handle the direct connection. `--server-url <url>` gives the server URL for SSE or HTTP, and `--transport <type>` takes `stdio`, `sse`, or `http`. The web, CLI, and TUI clients each define both flags.

```bash
mcp-inspector --server-url https://api.example.com/mcp --transport http
```

For an SSE server she would pass `--transport sse`. Redirecting a file entry is not what they are for: both flags apply to ad-hoc targets only, meaning one server named directly on the command line. A `--catalog` or `--config` file does not combine with an ad-hoc target.